**An event arrives ahead of its proof**

Picture a custom verifier that reads a fresh Access Transparency event and asks for its proof within moments. The event may have been served just before the log published a signed checkpoint that reaches its position. Nothing is wrong in that case, and a retry after a short delay is the correct handling. If the proof remains unavailable a day later, escalate it as an anomaly. In the beta transparency log, this timing race shows up as a `404` on the inclusion proof request.